**Q: The Claude Desktop sign-in page says "This server isn’t set up for sign-in." Our identity provider is configured, so why is the app complaining about a server?**

The server in that message is your LLM gateway. Claude Desktop on third-party (3P) couldn't read your `inferenceGatewayOidc` value, the single sign-on setting, so it fell back to treating the gateway itself as the sign-in server.

You can confirm this in `main.log`, in the app's logs directory. Look for this line:

```
gateway SSO: server does not advertise device_authorization_endpoint
```

When the sign-in page shows `This server isn’t set up for sign-in` and the log contains that line, look at the `inferenceGatewayOidc` value in your configuration. It is almost always missing or not valid JSON.